A reader checking what backs up the artifacts from the Claude Code Migration Kit's first dogfood run, the toml 0.10.2 migration known as run1-toml, is sent outside the example folder for the receipts. From `examples/run1-toml`, the pointer leads two levels up to the root of the anthropics/code-migration-kit-with-claude-code repository. The file that holds those receipts is `RUN-NOTES.md`.